An agent built on Managed Agents cannot be given the Claude API tool that lets Claude drive a browser run by your application. Outside Managed Agents, the model decides. In the Haiku family the tool runs on Haiku 5.5, for Sonnet it starts at Sonnet 5, for Opus it starts at Claude Opus 4.8, and the Fable and Mythos models support it as well. The tool in question is browser use, declared with the type `browser_toolset_20260801`.